A product manager at an analytics firm knows that the Model Context Protocol (MCP) gives outgoing features at least twelve months. He budgeted a full year from the new policy's adoption to replace his product's long-discouraged transport.

That budget is too generous for the two features grandfathered by SEP-2596, MCP's feature lifecycle policy (created 2026-04-17): the HTTP+SSE transport and the `includeContext` values `"thisServer"` and `"allServers"`. Both had been publicly deprecated well over twelve months earlier, so the window had in practice been served. SEP-2596 gave them a three-month grace period from the date it reached Final, matching the shortest window that expedited removal for security risks permits.

For HTTP+SSE, he should plan on that three-month earliest removal and migrate to Streamable HTTP. The `includeContext` values follow the schedule of Sampling (SEP-2577). Actual removal remains a Core Maintainer decision at release preparation.